**Naming an exact model version as the advisor**

To have one specific version give guidance in Claude Code, a user passes its full model ID:

```
/advisor claude-opus-5-5
```

The ID `claude-haiku-5-5` selects Haiku 5.5 in the same way, on v2.1.293 or later. Haiku 4.5 can't be chosen, since it is able to call an advisor but not to serve as one. A user who prefers Claude Code's default version of a family can give a family alias instead. The deprecated advisor tool accepts three of them: `fable`, `opus` and `sonnet`.